**Q: How big can a Cowork plugin get? Mine zips down to around 90 MB but it has a lot of reference files.**

Two default limits apply to a Cowork plugin package: 200 MB in size and 20,000 files.

The size limit is measured uncompressed, so the 90 MB zipped figure isn't the number to check. Look at how large the contents are once unpacked; if they expand beyond 200 MB, the package is over the default limit. Count the files as well, because a package made of many small reference files could go past 20,000 files while staying under the size limit.